# Runbook: trialing Claude Haiku 5.5 in place of Claude Haiku 4.5

**Reason for the trial.** Anthropic ran both models once on its Claude Managed Agents task set. Claude Haiku 4.5 passed 62% of attempts at $0.041 USD in token cost each. Claude Haiku 5.5, at `medium` effort, passed 93% at about $0.010 USD each. Scaled to 1,000 attempts, that is $41 USD for 620 passes against about $10 USD for 930, or about 84% less per passed attempt. Those figures describe Anthropic's tasks, so the trial measures yours.

**Procedure before switching production traffic:**

1. Find out whether the new model has data retention requirements.
2. Follow its migration guide. Swapping the model ID and nothing else can cause errors.
3. Audit the existing prompts against the new model.
4. Sweep effort, as described below.
5. Set the new model's score and cost per completed task beside the current model's.

**Notes on step 4.** The effort parameter controls the amount of thinking, tool calling, and self-verification that a Claude model performs. A level that suited the old model may not carry over, because models can differ in their default level and in how much they think at a given level. On the Messages API, for instance, Claude Opus 5.5 defaults to `medium`, while Claude Sonnet 5.5 and Claude Fable 5.2 default to `high`. Dropping effort usually lowers cost per task and often saves time, with an accuracy loss that varies by task and model.

Take a sample of real traffic and run it at two or three levels. Give every level its own session: a mid-session change to top-level effort invalidates the prompt cache and skews the comparison.

**Keep the result.** The curve of score against cost is the baseline that any later design with a second model has to beat.